**Team plan. What determines whether a fresh Cowork task opens in auto mode?**

The setting **Start new tasks in "Automatically approve" mode**, found in Organization settings > Capabilities, governs whether new chats and tasks in Claude Cowork can begin in "Automatically approve" (auto mode). It is on except in two cases: it has been turned off directly, or the companion setting **Allow "Automatically approve" mode**, which controls whether members can use the mode at all, is off. Timing matters too. On Team plans, the setting takes effect as "Automatically approve" rolls out as the default, so its effect depends on that rollout having reached your organization.